When the people in a nonprofit use email addresses from more than one domain, the question arises whether they can all belong to one Claude team. They can, since a shared domain isn't needed for all members. That holds for teams on Claude for nonprofits, and further questions are covered under Anthropic's topic of allowed email domains.